`connectors_used_count` in the Claude Enterprise Analytics API rises on November 9, 2026 for organizations that run Cowork sessions in the cloud (in Anthropic-managed environments). `distinct_connectors_used_count`, `distinct_user_count`, and `unclassified_call_count` can rise on December 14, 2026 for the same organizations. Neither change reflects a change in use: earlier dates omit most cloud-session connector activity from these fields and are not restated. Do not compare totals from opposite sides of either date.